An update to the OpenTelemetry monitoring export settings for an organization's Office agents shows up in the Compliance API activity feed as `org_office_agents_otlp_settings_updated`. Turning on the "Let Claude work across apps" setting for the organization produces `org_work_across_apps_enabled`, and turning it off produces `org_work_across_apps_disabled`. To check when that setting was switched on, filter by type:

```
GET /v1/compliance/activities?activity_types[]=org_work_across_apps_enabled
```